`/loop` is a bundled skill that ships with the Claude Code CLI. It schedules a recurring task locally, on your own machine, for up to 3 days at a time. The pattern is `/loop <interval> /<command>`: first how often to run, then which command to run. The Claude Code team at Anthropic runs these loops:

```
/loop 5m /babysit          # auto-address review, rebase, shepherd PRs
/loop 30m /slack-feedback  # auto put up PRs for Slack feedback
/loop 1h /pr-pruner        # close out stale PRs
```